**MCP connectors and Allowed domains in your own environments**

MCP connectors that you enable in your own Claude Code cloud environments work even when their hosts are absent from the **Allowed domains** field. The reason is the route: connector traffic travels through Anthropic's servers. To limit which tools Claude can reach, turn off any connector you don't need. This rule applies to your own environments, while organization-shared environments with restricted network access can require connector hosts to be listed.